**Q: Two things came up on my last sourcing round with the Claude for Manufacturing plugin. I wanted to nudge a slow supplier by mentioning what their competitor bid, and separately I had bids come back in two currencies. How is supplier-quote-request meant to handle those?**

On the first, the skill has Claude write the chase email without the competitor's bid and explain the omission. It regards the disclosure as the same leak as revealing the incumbent's price, which the skill keeps out of the RFQ package because it hands every bidder the number to land just under.

On the second, the supplier-quote-request skill applies no currency conversion. Bids quoted in two different currencies are also not ranked against each other.